Subagent tasks, deployments that must keep spending down while still reasoning well, intelligent processing at high volume, and applications that respond in real time all share a requirement: the lowest latency and price. A developer on Claude Platform who recognizes that requirement in a project should consider beginning with Claude Haiku 5.5, the model suggested for this need.